Send an SMS is the only endpoint in the SMS group for Zoom Contact Center in the granular OAuth scopes reference of the Zoom plugin, a partner-built Claude plugin in Anthropic's knowledge-work-plugins GitHub repository. The reference maps it to the scope `contact_center:write:sms:admin`, which combines the `write` action with the `sms` resource and ends in the `:admin` suffix.